**For a short backfill run I want heavier retrying and another endpoint. Copy my builder code and make a throwaway client? (Anthropic Java SDK)**

Skip the second client and call `withOptions()` on the one you have. It returns a variant with the changed settings that reuses the same connection pool and thread pools. The method is available on any client or service, and the object you call it on keeps its configuration. Run the backfill through the returned object:

```java
import com.anthropic.client.AnthropicClient;
import com.anthropic.client.okhttp.AnthropicOkHttpClient;

AnthropicClient client = AnthropicOkHttpClient.fromEnv();

AnthropicClient clientWithOptions = client.withOptions(optionsBuilder -> {
    optionsBuilder.baseUrl("https://example.com");
    optionsBuilder.maxRetries(42);
});
```

Requests made through `clientWithOptions` use `https://example.com` and a `maxRetries` of 42, while `client` behaves as it did before.